**MCP servers for Claude Agent SDK agents**

Model Context Protocol (MCP) servers connect an agent built with the Claude Agent SDK to external services. Through them an agent gains custom integrations and access to external data sources, which widens what it can do beyond built-in tools such as Bash, Read, Write and Glob. The Claude Cookbook's Python chief of staff notebook names MCP servers as the step that follows its multi-agent features, and the next notebook in the series, on the observability agent, covers them.